**In-flight handoffs and the `cma-dispatcher` sweep**

A handoff in `cma-dispatcher` is the delivery of a CMA work item to a session's sandbox pod on Kubernetes. While a session's handoff is in flight, the periodic sweep leaves that session alone under both of its deletion rules: the rule for sessions the API reports terminated or not found, and the `-retention-days` rule for old suspended claims. A handoff that resumes a suspended sandbox also stamps the `anthropic.com/last-active` annotation first, which is the annotation the retention rule reads.